Separate evals for separate features are the norm in a Claude-powered app. One application can easily hold ten things worth evaluating, for instance a classifier in one place, a summarizer in another and an agent loop somewhere else. These parts differ in the inputs they take and in how their outputs should be graded, so each gets an input set and a grading method of its own.